**Q: Claude Tag channel GET returns `null` for most settings. How do I see the effective values?**

Add the `include_inherited` query parameter. Every `GET` in the Claude Tag API (beta, Claude Enterprise only) that returns channels or workspaces accepts it:

```
?include_inherited=true
```

The default is `false`, in which case `settings` shows only what that channel or workspace stores itself, and anything it doesn't store is `null`. That explains your nulls. With `true`, `settings` holds the values that apply after inheritance from broader levels, so `enabled` and `guest_policy` always have a value. The parameter is spelled `includeInherited` in the Java and PHP SDKs and `IncludeInherited` in the C# and Go SDKs.